**My tool is literally called `get_stock_price`. Isn't "Gets the stock price for a ticker." enough of a description?**

No. In a Claude API tool definition, that one-line `description`, paired with a `ticker` parameter that has only a type and no description of its own, is too brief. Claude is left with many open questions about how the tool behaves and how to use it.

A good description covers four things: what the tool does, when to use it, what data comes back, and what each parameter means. For `get_stock_price`, say that it returns the latest trade price in USD, that it applies when a user asks for a stock's current price, and that it gives no other company information. Then describe the parameter in `input_schema`:

```json
"ticker": {
  "type": "string",
  "description": "The stock ticker symbol, e.g. AAPL for Apple Inc."
}
```